A product engineer added a feature to his team's Zoom app that needs more permissions than the first version did. He updated the app's settings this morning, yet the new feature still fails for a colleague who connected last month.

Scopes, the permissions that an OAuth app requests, have their own step in the OAuth 5-Minute Preflight Runbook of the partner-built Zoom plugin for Claude. It asks for three things. First, verify that the required scopes are added to the Zoom app. Second, re-authorize after scope changes. Third, ensure that the app type supports the requested behavior.

The engineer has handled the first item but skipped the second, so he asks his colleague to authorize the app again. If the feature still fails after that, the remaining item is whether his app type supports what he is trying to do.